The commerce-evals skill and the `/author-commerce-evals` command, both in the commerce-builder plugin (anthropics/commerce-agents), cover the reference's eval pattern: constructed state, one turn, code graders and a replay gate. That pattern replaces having no suite or using whole-conversation cases. The commerce-evals skill also applies to figures, terms and order facts. In the reference, a prompt rule ties each of them to a tool result in the same conversation, and eval cases grade it.